**Register updated or not: two endings for an `ncr-writeup` run**

Each run of the `ncr-writeup` skill in Claude for Manufacturing handles a single nonconformance report (NCR), so it adds a row to the Quality Register, which lists them all. Claude is instructed to look for the register on the `## Dashboards` line of the Open work page, then by an `Artifact` `list` for the exact title "<Site>: Quality Register", and to create it otherwise. The run then ends in one of two ways.

| | Update succeeds | Fallback |
|---|---|---|
| What is shown | The register, updated in place, with its URL | The Quality page in the conversation |
| Coverage | The collection's rows, computed in code | This NCR only, and the page says so |
| Open count | Computed from the rows | Never printed, since other rows could not be read |
| Message | "Private to you until you share it." | "The Quality Register was not updated: [reason]." |
| Row in the summary table | Present | Present, marked not stored |

A successful update adds the line "Internal: it lists customer names and notification deadlines. Check who you share it with." The skill rules out calling the register "shared" or "posted."

A request to close an NCR fails with the register. If it cannot be read or written, no close was recorded, and Claude must say that the NCR was not closed in the register and give the reason. Reporting an unwritten close is forbidden, and the page offers no in-page editing.

The skill's other outputs are the NCR document, a containment plan (by location, urgency-ordered, owners blank), a recurrence finding on prior records and whether the previous fix held, an escape notification draft when applicable, and a structured NCR that `root-cause-capa` consumes untransformed.